"Just tell it to ask for help more," a teammate suggests, after a game-engine plugin's coding agent on Claude Sonnet 5.5 is seen ignoring the stronger model it has been given.

The agent uses the advisor tool, a beta feature through which the working model (the executor) consults a frontier model on demand. The number to track is the consult rate, meaning how often the executor actually calls the advisor. The developer should measure it on the plugin's own tasks, add a system prompt that asks for consultations if the rate is low, and measure again afterward.

The second measurement is necessary because such a prompt may not help. On 20 SWE-bench Pro problems, Anthropic's suggested prompt made no clear difference for Claude Sonnet 5.5. Meanwhile the tool's definition adds about 1,000 prompt tokens per request even without a consultation.